**Email Thread Visualizer use case (`thread_visualizer`)**

Email Thread Visualizer is an example use case in the undated UI state proposal for the Claude Agent SDK email agent demo. The TypeScript file `thread-visualizer.ts` declares its state. Two components render it: `thread-graph.tsx`, a D3 graph, and `participant-network.tsx`, a network of participants. Its actions are `archive-thread.ts` and `mute-thread.ts`, and the listener `thread-builder-listener.ts` builds thread relationships.

```typescript
export const config: UIStateTemplate<ThreadVisualizerState> = {
  id: "thread_visualizer",
  name: "Email Thread Visualizer",
  description: "Visualizes email thread relationships",
  initialState: { threads: [] }
};
```